# Code review: a compaction script for the Python Claude Agent SDK

The submitted function asks a question, then sends `/compact`, the command that summarizes older messages in a conversation.

```python
async def main():
    async for message in query(
        prompt="Explain what this project does",
        options=ClaudeAgentOptions(max_turns=2),
    ):
        pass

    async for message in query(prompt="/compact", options=ClaudeAgentOptions(max_turns=1)):
        if isinstance(message, ResultMessage) and message.subtype == "success":
            print("Compacted")
```

**Comment 1: the first loop is unguarded.** A single-shot `query()` raises once it has yielded an error result, and hitting `max_turns` produces such a result. The exception would end `main()` before `/compact` is sent. Wrap the loop in `try`/`except`. TypeScript code needs `try`/`catch` for the same reason.

**Comment 2: the second call is not linked to the first.** Add `continue_conversation=True` so that `/compact` acts on the history just built.

**Comment 3: `success` is the wrong signal.** A continued session that has messages but nothing to summarize also ends in `success`, with the reason in the result text. One such text is `Not enough messages to compact.`, seen when there is a prompt but Claude has not replied yet. No `compact_boundary` system message arrives in that case, so test for that message.

Revised version:

```python
import asyncio
from claude_agent_sdk import query, ClaudeAgentOptions, SystemMessage


async def main():
    try:
        async for message in query(
            prompt="Explain what this project does",
            options=ClaudeAgentOptions(max_turns=2),
        ):
            pass
    except Exception as error:
        print(f"Session ended with an error: {error}")

    async for message in query(
        prompt="/compact",
        options=ClaudeAgentOptions(continue_conversation=True, max_turns=1),
    ):
        if isinstance(message, SystemMessage) and message.subtype == "compact_boundary":
            print(message.data["compact_metadata"]["pre_tokens"])
            print(message.data["compact_metadata"]["trigger"])


asyncio.run(main())
```